The request went out with a clear reply template, yet one vendor answered in a loose email: a price per lot, delivery in "about a week," and nothing on how long the price holds. A junior buyer is unsure whether to discard it or guess at the blanks.

Under the supplier-bid contract in Anthropic's claude-for-manufacturing plugin, neither happens. A bid record mirrors the mandated response format, so a reply that departs from it shows exactly where it fell short:

```yaml
conformance: off_format
fields_missing:
  - "unit price at 200 (quoted per lot)"
  - "price validity"
restatement_requested: true
```

The comparison in the `supplier-quote-request` skill lists a bid with `conformance: off_format` together with its `fields_missing`, and the restatement request is drafted. When the supplier restates, the final number in `bid_ref` increments and the new record names the old one in `supersedes`.